An application that sends its whole, ever-longer conversation to the Claude API on each call can lose time to that repeated upload. Before picking a fix, check three things: the task takes more than one call, the code leaves earlier history unmodified, and the workload needs neither context editing nor compaction. If all three hold, the lever to reach for is message threads, layered over prompt caching.